An auction house's lot-description writer, built in C#, carries two habits from its Claude Opus 4.5 days. A shared helper attaches randomness settings to each call, and every request ends with the first few words of Claude's reply already typed in so that descriptions begin with the lot number.

Both habits have to go before the model ID becomes `claude-opus-5-6`. The randomness settings are the sampling parameters `temperature`, `top_p` and `top_k`, and a Messages API request to Claude Opus 5.6 should omit all three. The pre-typed opening is a prefill, meaning an assistant turn placed last in the conversation. For Claude Opus 5.6, `messages` must not end that way; the property is `Messages` in C# and in Go. Either leftover alone can bring back a 400 error, so removing just one of them isn't enough.